**Looking at the Foundry YAML for self-hosted Claude Managed Agents, I see no field for a key or a URL. Is the example incomplete?**

It's complete. Microsoft Foundry needs the provider value and the name of your Foundry resource:

```yaml
inference:
  provider: foundry
  foundry:
    resource: my-resource
```

`inference.foundry.resource` takes the resource name, which is the first part of the hostname `<resource>.services.ai.azure.com`. The value `my-resource` corresponds to `my-resource.services.ai.azure.com`.

There's no key field in that block because the credential comes from the server's environment. It can be a Foundry API key, set in `ANTHROPIC_FOUNDRY_API_KEY`, or Microsoft Entra ID, which the server uses when that variable is left unset.